The `/semester-handoff` skill in Anthropic's legal-clinic plugin saves each per-case handoff memo and the cohort summary in a folder for the semester:

```
~/.claude/plugins/config/claude-for-legal/legal-clinic/handoffs/[semester]/[case_id].md
~/.claude/plugins/config/claude-for-legal/legal-clinic/handoffs/[semester]/_summary.md
```

After generating them, the skill routes the documents according to the clinic's supervision model, which is one of three: formal queue, configurable flags or lighter-touch.